**The `context-1m` beta and Claude Code's 200K limit**

A `context-1m` beta, requested in Claude Code through the `ANTHROPIC_BETAS` variable or the `--betas` flag, asks the API for the 1M window on a model that accepts that beta. It keeps doing so even when `CLAUDE_CODE_DISABLE_1M_CONTEXT=1` is set. If nothing compacts the session at 200K, Claude Code warns that the 200K limit isn't enforced and that the session can grow past it. Setting `CLAUDE_CODE_AUTO_COMPACT_WINDOW=200000` makes auto-compaction compact at the 200K boundary.